**Which key and scope for listing RBAC groups with Claude Code managed settings?**

Use an organization-level Admin API key that has the `read:claude_code_managed_settings` scope. That is the accepted credential for `GET /v1/organizations/claude_code/managed_settings/rbac_groups`, the endpoint that lists RBAC Groups with Claude Code managed settings. Pass it as a bearer token:

```bash
-H "Authorization: Bearer $ANTHROPIC_API_KEY"
```

The right key is not enough by itself. The Claude Code Managed Settings API is in beta and limited to Claude Enterprise organizations, and each call needs the header `anthropic-beta: ce-claude-code-managed-settings-2026-10-06`. Leaving that header off, or calling from an organization that isn't enabled for the beta, gives you a `404`.